**Q: I maintain an MCP client. If a server sends a URL mode elicitation for some third-party OAuth flow, do I need to swap out my bearer token afterwards or handle the credentials?**

You do neither. In the design from the Model Context Protocol proposal SEP-1036 (2025-07-22), URL mode elicitation lets a server direct the user to a URL for a sensitive interaction that bypasses the client. Your client's bearer token remains unchanged, because the elicitation is not about authorizing the client's access to the MCP server.

The proposal describes the client's only responsibility here as giving the user context about the elicitation URL that the server wants them to open. The sensitive data is not exposed to your client. SEP-1036 is a historical record of the accepted design, so review the current MCP specification for authoritative client requirements.